**The `claude-runner` Compose service**

`claude-runner` is the service in the Docker Compose recipe for a Claude Code self-hosted runner, the process that executes cloud sessions inside your network. It runs `self-hosted-runner` with a capacity of 4 and `/workspace` as the base directory, restarts on every exit, and gets 90 seconds to stop. Self-hosted environments are in public beta on Team and Enterprise plans. The recipe is intended for evaluation, because restarts reuse the container's filesystem.

```yaml
services:
  claude-runner:
    image: <your-registry>/claude-runner:latest
    command:
      - self-hosted-runner
      - --environment-secret-file
      - /run/secrets/environment-secret
      - --capacity
      - "4"
      - --base-dir
      - /workspace
    secrets:
      - environment-secret
    restart: always
    stop_grace_period: 90s

secrets:
  environment-secret:
    file: ./environment-secret
```